**I searched a report for an incident number and got back a section about finances that never mentions it. Is my vector search broken?**

It's probably working as designed. Semantic search, the embedding-based retrieval used in RAG pipelines, looks for passages that are close in meaning, and a passage can be close in meaning without containing your identifier. The Claude Academy course "Building with the Claude API" shows this very case: a semantic search for the incident ID "INC-2023-Q4-011" returned the cybersecurity section, which does contain the ID, along with a financial analysis section that says nothing about the incident. To favor passages holding the literal ID, add a lexical (exact term) search such as BM25 alongside the semantic one.